Making `/v1/sessions` unwritable on Claude Platform on AWS takes an IAM policy that denies these four actions:

```text
aws-external-anthropic:CreateSession
aws-external-anthropic:UpdateSession
aws-external-anthropic:ArchiveSession
aws-external-anthropic:DeleteSession
```

Those denials cover every write route under that path, but one way to affect a session is left. For sessions that run in a self-hosted environment, stopping the session is still possible for any principal granted `ProcessEnvironmentWork`.